Puzzles for a Claude chess-tactics explainer run from one-move mates to deep endgames, so scores swing widely. A rewritten prompt seems to nudge nearly every puzzle upward, yet the two versions' confidence intervals overlap and the developer is ready to discard it.

The overlap does not settle the question. In the hillclimb state schema v2, which defines `state.json`, a `SplitScore` holds a score with an optional unpaired interval, and that interval reflects the spread between easy and hard cases. A `PairedDelta` takes each case's variant mean minus its reference mean and builds the interval over those differences, so between-case variance cancels. This makes it the more powerful test: unpaired intervals can overlap while the paired delta is clearly non-zero. The developer should read `significant` on the `PairedDelta` in the variant's `paired` field, which is true when that interval excludes zero.